**Q: Our Claude Code OpenTelemetry dashboard filters on `[1m]` in the model name and went blank. What else changed in the telemetry?**

Claude Code 2.1.347 (December 14, 2026) changed two attributes on `claude_code.llm_request` spans:

- `gen_ai.request.model` drops the `[1m]` tag, which explains your empty filter.
- `gen_ai.response.id` is the message ID, and it's absent on failed requests.

Update any query that matches `[1m]` in that attribute or that expects a response ID on every span. The release also extended the exporter. It added retries to OpenTelemetry exports over HTTP when the collector can't be reached, and it added support for IPv6 addresses and for `user:password@` in endpoints.